**Research preview MCP tunnels in claude.ai**

A research preview tunnel is an MCP tunnel in claude.ai that has its own upgrade guidance, titled "Upgrading from research preview". The tunnel's page identifies it in any of three ways: it shows a **Beta** badge, it shows **Beta token**, or it has no **Connect tokens** section. An operator who already has such a tunnel reads that upgrade guidance first, before following the Claude Enterprise steps for applying a change to a running tunnel.